**Troubleshooting: a workflow run may start 1,000 agents, yet the server's figure is 128**

*Applies to:* self-hosted Claude Managed Agents with dynamic workflows (beta). In a dynamic workflow, an agent writes a script that starts many agents and combines their results, and the server executes that script in the background as a workflow run.

*Situation:* A team expects an agent to review 600 documents with one workflow agent per document. Someone reads that a run can start 1,000 agents by default and assumes that one server will work on all 600 simultaneously.

*Cause:* Two separate numbers are being confused. The 1,000 is the default count of agents that a single run can start. The 128 is about concurrency: while `scheduler.max_concurrent_turns` keeps its default value, one server runs at most 128 workflow agents at the same moment.

*What to check:*

1. Read the 128 as a per-server figure. It describes each server, not each run or each session.
2. Confirm that `scheduler.max_concurrent_turns` is still at its default, because the figure of 128 is tied to that default.
3. Count ordinary turns separately. The 128 workflow agents come in addition to the 128 other turns that the server handles, so they aren't subtracted from them.
4. Look at `workflows.max_live_threads_per_run` and `workflows.max_live_threads` in the settings file. Lowering them lets fewer agents work at once, the first in each new run and the second across all of a session's runs.

*Watching progress:* The application that uses the session can follow the workflow run's states and events from the client side, which shows how the run is advancing.